Font color can tell a reader what kind of content a cell in a Leveraged Buyout (LBO) workbook holds. A cross-sheet link like `='Operating Model'!C10` is green (008000), while a plain same-tab reference with no calculation, like `=B45`, is purple (800080). Any formula with operators or functions, `=-MAX(0,B4)` for instance, is black (000000), and a typed input that references nothing else is blue (0000FF). Claude is given this four-color convention by the lbo-model skill, which Anthropic publishes in the model-builder plugin of its anthropics/financial-services repository.